**Q: Is `mcp.allowed_hostnames` relevant to OAuth on self-hosted Claude Managed Agents? Our `mcp_oauth` credential refreshes against a host that I haven't listed there.**

It is, and that host needs to be added. A self-hosted Claude Managed Agents server connects to two kinds of token endpoints only when their hosts appear in `mcp.allowed_hostnames`:

1. The endpoints that refresh `mcp_oauth` vault credentials, which is your case.
2. The endpoints named by the OAuth authorization servers that you list for workload authorization grants.

The second kind is easy to miss. Listing an authorization server lets the server connect to it, but the token endpoint that it names must still be on a host in `mcp.allowed_hostnames`. An endpoint on an unlisted host is one that the server doesn't contact.